**Lecture notes: builders versus initializers for async tools (Java and C#)**

*Topic.* A tool call that takes minutes, such as a build, need not hold up a conversation on the Claude Messages API. With async tools, the application sends a `tool_result` whose `status` is running, then another result for that call once the work ends. Two things must exist in an SDK for this: the wait tool as an entry in `tools`, and `status` on `tool_result`. Python has them, and so do TypeScript, C#, Go, Java, PHP, Ruby and Rust. Today's comparison covers Java and C#.

*Java chains builder methods.*

```java
AnthropicOkHttpClient.builder().fromEnv().maxRetries(10).build()

ToolUnion.ofWaitTool20261101(
    WaitTool20261101.builder().maxWaitSeconds(600L).build())
```

The limit is a long literal, `600L`, and the built tool is wrapped by `ToolUnion.ofWaitTool20261101`. For a running result, start from `ToolResultBlockParam.builder()` and call `.status(ToolResultBlockParam.Status.RUNNING)`. The status type is nested inside `ToolResultBlockParam`.

*C# assigns properties between braces.*

```csharp
AnthropicClient client = new() { MaxRetries = 10 };

new WaitTool20261101 { MaxWaitSeconds = 600 }
```

The second expression goes into a `List<ToolUnion>` as written. A running `ToolResultBlockParam` gets `Status = ToolResultBlockParamStatus.Running`, where the type name is a single word with no dot before `Status`.

*Common to both.* The class name `WaitTool20261101`, the 10 retries and the 600-second ceiling on one wait match across the two examples. So does one restriction: `status` and `is_error` are mutually exclusive within a block. Should an SDK helper add `is_error` automatically, leave it aside and build that `tool_result` by hand.